**One request, four cached segments: a textbook passage on Claude prompt caching**

Prompt caching in the Claude Messages API stores a prefix of the prompt so that later requests can resume from it. Explicit breakpoints, written as `"cache_control": {"type": "ephemeral"}`, mark where cached segments end, and four are available. The request body below, for a museum guide, uses all of them.

```json
{
  "model": "claude-opus-5-6",
  "max_tokens": 1024,
  "tools": [
    {"name": "search_exhibits", "description": "Search exhibit records",
     "input_schema": {"type": "object",
       "properties": {"query": {"type": "string"}}, "required": ["query"]}},
    {"name": "get_exhibit", "description": "Fetch one exhibit by ID",
     "input_schema": {"type": "object",
       "properties": {"exhibit_id": {"type": "string"}}, "required": ["exhibit_id"]},
     "cache_control": {"type": "ephemeral"}}
  ],
  "system": [
    {"type": "text", "text": "...guide instructions",
     "cache_control": {"type": "ephemeral"}},
    {"type": "text", "text": "...exhibit notes",
     "cache_control": {"type": "ephemeral"}}
  ],
  "messages": [
    {"role": "user", "content": [
      {"type": "text", "text": "Which rooms show Roman coins?",
       "cache_control": {"type": "ephemeral"}}]}
  ]
}
```

The first breakpoint is on `get_exhibit`. Since that is the last tool, it covers `search_exhibits` too, which needs no marker. The second closes the static instructions. The third closes the exhibit notes, which serve as the knowledge base for retrieval-augmented generation (RAG). Giving the notes their own block, after the instructions, means that curators can swap them without invalidating the cached tools or instructions. The fourth is on the text block of the final user message and caches the conversation as it grows.

When this request is sent for the first time, nothing has been stored yet, so `cache_read_input_tokens` in the response's usage is 0. `cache_creation_input_tokens` totals the tools, the instructions, the exhibit notes and the conversation history. `input_tokens` counts only what follows the final breakpoint, and with that breakpoint on the visitor's question the figure is near 0.